A procurement officer is comparing several AI coding tools and wants to hear from someone who made the same comparison for software with complicated domain rules. Marc Lecoultre, Chief Technology Officer of the Swiss consultancy OWT, spoke to that choice in Anthropic's case study on Medgate, a European telemedicine provider. "We evaluated multiple AI coding solutions, but Claude Code's ability to understand complex healthcare domain logic while maintaining code quality standards was exceptional," he said. His judgment names two things together: grasping the healthcare logic and keeping to code quality standards. The officer should record it as the assessment of OWT's CTO, whose firm worked with Medgate on the three-month Claude Code pilot and integrated the tool into Medgate's development workflows.